**Questions and answers: getting fast mode on Claude Opus 5**

*What is fast mode, and does Claude Opus 5 have it?*
Fast mode runs the same Claude model on a faster inference configuration, producing up to 2.5x more output tokens per second at premium pricing. Claude Opus 5 has it as a research preview, which is a different status from "available."

*Where is that preview offered?*
It is listed only for the Claude API, where it covers both the Messages API and Managed Agents. No Google Cloud or Microsoft Foundry platform lists fast mode for Claude Opus 5.

*How does a team get access?*
Contact your account manager.

*Does the request need anything besides `speed: "fast"`?*
Messages API requests to Claude Opus 5 also need the beta header `fast-mode-2026-02-01`. That requirement is listed for the Messages API and for this one model. Claude Fable 5.2, Claude Mythos 5.2, Claude Opus 5.6 and Claude Opus 5.5 are not listed as needing the header.

*What is a beta header for?*
On Claude Platform, a beta header opens access to experimental features and new model capabilities before they join the standard API.

*Which models offer fast mode on the Claude API outside of research preview?*
That depends on the product. Through the Messages API, fast mode is available for Claude Fable 5.2, Claude Mythos 5.2 and Claude Opus 5.5. Through Managed Agents, it is available for Claude Opus 5.5. On the Claude API, Claude Fable 5.2 and Claude Mythos 5.2 have fast mode through the Messages API only, so Claude Opus 5.5 is the one model with available status in both products.